**Q: Everybody rounds their numbers up a little in proposals. Isn't padding our results just a style choice as far as the grant-rfp-writer skill is concerned?**

No. According to the gotchas file for grant-rfp-writer, part of Anthropic's small-business plugin, inventing past performance or outcomes "is a legal exposure, not a writing choice," and a single sentence creates it. The file's reasoning is that on a federal application the certification page states the submission is true and complete, and false statements carry consequences under the False Claims Act. Its illustrative bad example claims "over 500 students annually" with "strong outcomes" when the real figure is 380 and the outcomes claim has no source. The plugin itself notes that it does not provide legal advice and that outputs should be reviewed before use.